**Request tier increase** is the control on the Rate limits page of the Claude Console (platform.claude.com/spending/rate-limits) for asking Anthropic to raise an organization's Claude API limits. It covers both higher rate limits and a higher monthly spend cap, which is the most an organization can spend on the API in a calendar month. Anthropic support can raise limits too, and urgent needs should go there, at support.claude.com.